A sales analyst notices on Monday that his weekly pipeline summary, which Claude normally produces on a schedule, never arrived. He opens the workspace where he set it up and can read everything but change nothing. An owner had adjusted the organization's settings on Friday.

His setup lives in the new version of Claude projects, in public beta on Team and Enterprise plans, and the symptoms match Projects being off. When Projects is off for an organization, existing projects on the new version are read-only, except for some early access users, and scheduled tasks in those projects stop.

The organization-level setting is Project coordinator. An Owner or Primary Owner can turn it on, and on Enterprise plans so can a user whose custom role has Owner access. He should take the request to one of them.